Consensus estimates, as the earnings-analysis skill in Anthropic's financial-services repository uses them, come from Bloomberg, FactSet, Refinitiv or Yahoo Finance and are needed for beat/miss analysis, the comparison of reported results with estimates. The skill marks one condition as critical: the estimates must be from before the earnings release. To ensure the consensus is pre-announcement, Claude is told to look for an "as of" date that precedes the earnings.